**What counts as noise across effort levels**

Noise, in a Claude API effort sweep run only once, covers gaps of a task or two in pass rate and gaps of cents in mean cost. A sweep replays sample requests at each `output_config.effort` level, and differences that small do not rank the levels. The remedy is repeat trials, limited to the settings still in contention. Since those trials cost money as well, they are proposed together with their price.